**`BetaGoogleManagedBucketReference`**

`BetaGoogleManagedBucketReference` is an object in the Claude API's beta Google-managed data controls, which cover Claude on Google Cloud's Agent Platform. It identifies a Cloud Storage bucket by the project that holds it and by its own name, using two string fields:

```
bucket_name: string
project_number: string
```

`bucket_name` is the bucket's Cloud Storage name. `project_number` is the number of the Google Cloud project that holds the bucket, written in decimal.